To save disk space, a build engineer symlinks entries in `.git/objects` to a shared cache on the machines that host Claude Code's self-hosted runner. After an upgrade, Claude's git reads failed in those clones, and other sessions paused for approval on `git ls-remote`.

Both symptoms trace to a breaking change in Claude Code 2.1.348 (December 15, 2026) for self-hosted runner git reads without workspace trust. Those reads now:

- fail on a symlinked `.git/index` or `.git/objects` entry
- ask first for `git ls-remote`
- ask first after a prefix like `timeout`
- ask first on Windows

He should provision clones for these sessions without those symlinks. He should also expect an approval question when a read uses `git ls-remote`, follows a prefix such as `timeout`, or happens on a Windows runner.